If Entra ID rejects sign-in for Claude Desktop on 3P (third-party) with Microsoft Foundry and the deployment uses the default sign-in flow, check the **Authentication** section of the app registration. The default is the device-code flow, used when `inferenceFoundryAuthFlow` is unset or `device-code`, and Entra ID refuses it unless one setting is turned on. The setting to enable is **Allow public client flows**.